`--workspace-id` and `ANTHROPIC_WORKSPACE_ID` tell the Claude Platform `ant` CLI which workspace to run a command in. You supply one of them when you authenticate with a personal or service account key that is scoped to the organization. The CLI reads the environment variable automatically. Whichever form you choose, the value must be a `wrkspc_...` ID.

```bash
ant messages create \
  --workspace-id wrkspc_01... \
  --model claude-opus-5-6 \
  --max-tokens 1024 \
  --message '{role: user, content: "Hello, Claude"}'
```